Sessions are not isolated from one another in Anthropic's baseline claude-quickstarts self-hosted Docker demo; its containers limit damage to the host only. Since agents execute arbitrary bash, each one can read its container's environment, and `on-work.sh` places the same credential there that the host poller uses to claim work. `ant beta:worker run` needs it for skills downloads, lease heartbeats and the session's event stream. That shared credential is the environment key. For isolation between sessions, the `docker-memory/` variant demonstrates per-session tokens along with their cost.